Missed opportunities for growth were the concern behind one insurer's decision to put AI at the core of its underwriting business. Some applicable submissions went unreviewed because the resources to review all of them were lacking, and the process was held back by the manual intake and review of data that brokers, clients and third parties supplied in many formats. The insurer was AIG, which recognized the problem in 2023, as Anthropic recounts in its customer case study on the company.